**Q: I've always heard that AI slides come out off-brand, with charts that are just screenshots nobody can edit. Is Claude in PowerPoint like that?**

It isn't. Claude in PowerPoint, the Claude add-in for Microsoft 365's presentation app, reads your slide master, fonts and color scheme, and then builds slides to match them. The charts it generates are native and editable PowerPoint charts, not pasted images, so you can keep working on them afterward. Claude also operates on whichever slide you have selected, which means you can click a particular slide and ask for the change you want there.